**I just started the end-to-end eval from the Claude Cookbook RAG guide and the progress bar is crawling. Did I break something?**

Probably not, because this evaluation is slow. The recorded run in the Retrieval Augmented Generation guide (July 2, 2024) covered 100 questions at roughly 6 to 7 seconds each and took about 9.5 minutes to reach question 89:

```
Evaluating End-to-End:  89%|████████▉ | 89/100 [09:31<01:14,  6.74s/it]
```

Those timings came from older models: Claude 3 Haiku generated the answers and Claude 3.5 Sonnet judged them. A full run can also hit rate limits, depending on your usage tier. If you want to conserve tokens, consider skipping the full end-to-end evaluation.